**Served versions and stored versions: why a GKE upgrade can stall sandboxes**

Self-hosted Claude Managed Agents gives each session a sandbox pod, created by a dispatcher through the Agent Sandbox API. On Google Kubernetes Engine (GKE), that API moves from `v1alpha1` to `v1beta1`. Two things matter during the move: which versions the cluster lists, and which version each resource type records as stored.

Suppose a cluster reaches GKE 1.37.2-gke.1325000 while the move is unfinished. Recovery begins by listing the versions:

```bash
kubectl api-versions | grep agents.x-k8s.io
```

When both versions appear, the stored versions need fixing. When `v1beta1` appears alone, the work is per environment: reinstall the sandbox chart where the install still uses `v1alpha1`, and update owner references (step 6 of the move) everywhere else.

As long as any resource type records `v1alpha1`, sandboxes neither start nor resume, and the dispatcher's log contains `failed to convert object version`. Step 5 of the move rewrites the record. This is the patch for one type, and `sandboxclaims`, `sandboxtemplates` and `sandboxwarmpools` (all under `extensions.agents.x-k8s.io`) get the same one:

```bash
kubectl patch crd sandboxes.agents.x-k8s.io --subresource=status \
  --type=merge -p '{"status":{"storedVersions":["v1beta1"]}}'
```

The patch could leave every object of a type unreadable. Consult Google Cloud support beforehand, with one exception: step 4, which stores every object as `v1beta1`, already patched all objects on 1.36.3-gke.1767000 or a later 1.36 version.

After the patches, keep listing the API versions until `v1alpha1` is gone, and then apply the `v1beta1`-only fix described above.

The last stage is the migration check. A new session and an older session must each run a command. If one fails, read `kubectl -n cma logs deployment/cma-dispatcher`. A maintenance exclusion stays in place until both sessions work and neither of the migration's version checks shows `v1alpha1`.